A website builder lets customers describe a change in plain language while an agent edits their theme code. The developer assumes that Claude Opus 4.7 already runs at the recommended level for coding, because nothing in the request says otherwise.

The recommended start and the default differ. For coding and agentic use cases on Claude Opus 4.7 and Claude Opus 4.8, the advice is to begin at `xhigh` effort, the parameter that controls token spending. The API default on both models is `high`. Reaching `xhigh` takes an explicit value, and whatever is passed overrides the default:

```json
{
  "model": "claude-opus-4-7",
  "max_tokens": 64000,
  "messages": [{"role": "user", "content": "Make the header sticky on mobile"}],
  "output_config": {"effort": "xhigh"}
}
```

This Messages API body also sets a large `max_tokens`, which both models need at `xhigh` or `max`; 64k tokens is a reasonable start.